**At what point do I link my new non-ZDR Google Cloud project in the Verification Portal?**

After your Anthropic account team confirms that they're keeping zero data retention (ZDR) off it, and not before. This applies to Claude Models on Google Cloud (Google managed), where ZDR can cover any project linked to your company.

Create the new project for requests that shouldn't get ZDR, such as ineligible end customers using models that your terms cover. Set it up to meet the 30-day data retention requirement of the models it uses. Then ask the account team to keep ZDR off that project, and leave it unlinked in the Verification Portal until their confirmation arrives.